**The claude-quickstarts PR template only sorts changes into bug fixes and new features, correct?**

No, it has five categories. In the anthropics/claude-quickstarts GitHub repository, Anthropic's collection of starter projects for the Claude API, the pull request template (`.github/pull_request_template.md`) includes a Type of Change section with these checkboxes:

```markdown
## Type of Change
- [ ] Bug fix
- [ ] New feature
- [ ] Documentation update
- [ ] Code refactoring
- [ ] Other (please describe):
```

Beyond bug fix and new feature, a contributor can mark a documentation update or code refactoring. A change that fits none of those four goes under Other, and that option asks the contributor to describe what kind of change it is.